A platform administrator at a logistics company has budgeted for two Claude models and listed them in `availableModels`. She wants to be sure that when Claude Code on Amazon Bedrock finds a default model missing at launch, it doesn't settle on some third model she never approved.

The setting she needs is `enforceAvailableModels`, placed in managed settings. At startup, Claude Code checks that the account can use the models it plans to run, and it can fall back to another model when an unpinned default isn't available. With `enforceAvailableModels` set, both the checks and their fallback are limited to models that the `availableModels` list permits.

```json
{
  "availableModels": ["us.anthropic.claude-opus-4-8", "us.anthropic.claude-sonnet-4-5-20250929-v1:0"],
  "enforceAvailableModels": true
}
```

Two conditions apply: this works on the Amazon Bedrock Invoke API, and it requires Claude Code v2.1.287 or later.